**Q: Selecting a long block of text in Claude Code's fullscreen mode by dragging is awkward on my trackpad. Any alternative?**

Use Shift-click. Claude Code 2.1.345, released on December 10, 2026, added a way to select text in fullscreen mode without dragging: click where the selection should start, then hold Shift and click where it should end. There is one condition, and it depends on your terminal. The feature works in terminals that pass Shift-clicks to Claude Code. If nothing gets selected on 2.1.345 or later, your terminal may not be passing the Shift-click along.